`web_search_20260209` marks the point where dynamic filtering begins for web search on the Claude API, and `web_fetch_20260209` marks it for web fetch. Dynamic filtering means that Claude writes and executes code to filter search results before they reach the context window, on Claude 4.6 and later models (Fable and Mythos included). Later versions, such as `web_search_20260318`, have it built in as well. The previous `web_search_20250305` remains available and does not include it.